A clinical professor running a consumer protection clinic wants student letters written at the reading level she expects, carrying the clinic's correct phone number, and passing through her review process. She asks how Claude would know any of that. In the legal-clinic plugin from Anthropic's anthropics/claude-for-legal repository, the `client-letter` skill for routine client correspondence tells Claude to start by loading the clinic's configuration file:

```
~/.claude/plugins/config/claude-for-legal/legal-clinic/CLAUDE.md
```

That file supplies the plain-language standards, the supervision style and the clinic's contact information. The skill then has Claude match the letter type to a template and run a plain-language check. The result is output with an AI-assisted label and supervision routing, so the draft is marked as AI-assisted and directed to review in line with the clinic's supervision style.